**Q: I do all my work in a separate workspace, and I clicked Skip for now on authentication when I made the app. Can I still publish for Sign in with Claude?**

Fix both first. The Claude Console can send a review only from your organization's default workspace, so switch to it before submitting. If that default workspace is in the EU, the Console can't send the review at all, and you contact Anthropic support.

**Skip for now** appears for confidential clients, the type for apps with a back end, and a confidential client needs client authentication set up before publishing. On the OAuth app's **Client authentication** tab, create a client secret or configure a signed JWT from your identity provider. Public clients skip that setup. Sign in with Claude is a beta service.